Claude Fable 5 has its own writing defaults, and Anthropic notes that users may see a more terse or hard-to-follow style in longer sessions. In Claude Cowork, voice, tone and style can be adjusted by prompting or through project instructions, for example "use plain, straightforward, direct language." For documents needing a specific voice, Claude can read the user's past writing through connectors or existing files and save what it finds as a skill, a stored procedure to call on for similar work. People who use memory should occasionally check what Claude has saved about their writing preferences.